**How far should I trust the "not scannable" warning?**

*Seeing `marketplace_sync_plugin_not_scannable` on one plugin out of twelve. So that one fails the scan and the other eleven pass, right?*

Neither conclusion is certain. In a marketplace validation report from the Claude Enterprise Plugins API, this warning is an estimate that the plugin's files are too repetitive for the content scan. Validation does not run the scan itself.

The warning also says nothing about your settings, because the report includes it even for organizations that do not scan plugins. As for the other eleven, a scan can end `errored` for a plugin that never received the warning. Like any warning, it does not turn `valid` to `false`. For the flagged plugin, look for a repetitive file, often a log or data file.